**How Claude Code slash commands grew between 1.0.54 and 1.0.70**

Using an @-mention inside the arguments of a slash command has been supported in Claude Code since version 1.0.70. Naming a model for a slash command arrived earlier, in version 1.0.57. The oldest of these three changes, from version 1.0.54, concerns the frontmatter of custom slash commands, which gained `argument-hint`.